**My Linux machine ended up with the MCP Inspector's plaintext `secrets.json`. I'd much rather use a real keychain. Do I have to retype everything?**

No retyping is needed in the normal case. First make a keychain reachable, in one of two ways: install libsecret and run a Secret Service (`gnome-keyring` is one example), or run the MCP Inspector inside a desktop session.

At its next start the Inspector selects the keychain, moves the secrets from the file into it, and deletes the file. A few details govern that hand-off. If the keychain already holds a value, it wins over the file's copy. Deletion happens only once every entry is accounted for, and a file the Inspector can't decrypt is left where it is.